An internal tool at a game studio takes its API key in a custom header and its search terms in the URL. The developer who maintains it assumes that when Claude calls the tool from Slack, Anthropic learns only the hostname.

That assumption is wrong for Claude Tag's self-hosted Agent Proxy (public beta), the proxy an organization runs in its own network for sessions in a self-hosted environment. Before forwarding an HTTP or HTTPS request, the proxy sends Anthropic a check whose details include the method, scheme, host, port, path, and content length. The check also holds a random request ID, the features the proxy supports, and a credential for the session. By default it carries the whole query string and every header the proxy doesn't remove, with values. Cookies and API keys in headers other than `Authorization` are included, so his custom key header and search terms are sent too.